**Five mistaken beliefs about federated Claude API credentials**

Workload Identity Federation lets a workload swap a signed JWT from its identity provider for a short-lived Anthropic access token. These assumptions about it are wrong.

**"An unexpired JWT can be exchanged again."** When the JWT includes a `jti` claim, the default allows one exchange. The next attempt is refused with the reason `jti_reused`. Retry loops that resend a cached JWT cause most of these failures, so code that fetches its own tokens should request a new JWT per exchange.

**"Restarting the process clears the error."** A fresh process presenting a JWT that was already exchanged is rejected for the same reason. So is an Anthropic SDK refresh that reads a token file nobody has rotated.

**"The federation rule alone sets the token's lifetime."** The JWT limits it too. The Anthropic token lasts at most twice the JWT's remaining lifetime, with a 60-second minimum, which stops it from surviving much longer than the identity behind it.

**"Federation variables beat any profile."** They beat the implicit active profile, which is tier 5 in the SDK's precedence and is consulted only when nothing earlier yields a credential. A profile chosen explicitly with `ANTHROPIC_PROFILE` is tier 3 and overrides the federation variables at tier 4.

**"Deleting the old API key is how you switch over."** Deletion is the final step. First strip `ANTHROPIC_API_KEY` from every place that injects it, and rerun the CLI's `ant auth status` to confirm that federation now wins. Remove the key on the Claude Console's API keys page (`platform.claude.com/keys/api-keys`) only when the workload is already running on the federated token.